Midnight UTC on March 1, 2024 can be sent to a Claude Platform Compliance API time filter as `2024-03-01T00:00:00+00:00` or `2024-03-01T00:00:00Z`. Dropping the offset makes the local session list answer `created_at.gte: Input should have timezone info`. A `created_at.*` or `updated_at.*` value that cannot be parsed at all gets a message like `created_at.gte: Input should be a valid datetime or date, invalid character in year`. Each failure is a 400 `invalid_request_error`. The format to follow is RFC 3339 with an explicit UTC offset.